**Retrying after `Claude Code didn’t finish starting in time`**

The Claude Code startup timeout in the VS Code extension means the extension stopped a `claude` process that hadn't reported ready in time. Sending a message is the way to try again. Sign-in is the exception: when the error appeared while the user was signing in, where it starts with `Subprocess initialization did not complete within`, the retry is to select the sign-in method again.